A screenwriting feedback app has months of stored data in its Claude Platform workspace. The founder assumes that linking the company's own encryption key will sweep all of it under that key, and asks the developer to schedule the change.

Customer-managed encryption keys (CMEK) don't work backward that way. Whatever a workspace already holds remains under Anthropic's key after the customer's key is attached, and for that reason a new workspace is the recommended target. The workspace must also be one that retains data. The developer picks a new, data-retaining workspace and attaches the validated key through the Admin API's Python SDK, using the workspace's `wrkspc_` ID:

```python
import anthropic

client = anthropic.Anthropic()

workspace = client.organization.workspaces.update(
    "<workspace-id>", external_key_id="ekey_<id>"
)
```

Attaching can't be undone, so the choice of workspace has to be settled before this call runs.